**After deleting `Type`, my C# initializer is empty. How do I construct the object?**

*It's `BetaManagedAgentsAlwaysAllowPolicy`, which had nothing else to set.*

Call it with empty parentheses. The Claude C# SDK v13 (API version `2026-10-21`) removed the enums of required one-value properties, and the constructor now fills those properties in. A class left with no required property needs no arguments. A class left with exactly one gains a constructor that takes that value, as an alternative to the object initializer.

```csharp
// No required property left
new BetaManagedAgentsAlwaysAllowPolicy();

// One required property left
new BetaManagedAgentsTextBlock("Hello Claude!");
```